**A Clinic Semester with the Claude for Legal `legal-clinic` Plugin**

The `legal-clinic` plugin in Anthropic's Claude for Legal repository (anthropics/claude-for-legal) supplies agents for law school clinics. Its commands can be laid out along a term. Every output is a draft for attorney review, not legal advice.

**Start of term.** New students run Student Ramp (`/legal-clinic:ramp`), the semester onboarding agent. It covers clinic procedures, walks through the tools and sets practice exercises.

**A new client arrives.** Clinic Intake (`/legal-clinic:client-intake`) structures the intake, spots issues that cross practice areas and raises conflict flags.

**Research begins.** Research Roadmap (`/legal-clinic:research-start`) proposes statutes to check, areas of case law and Westlaw search terms. What it returns are leads, not citations.

**Analysis is written up.** Case Memo Scaffold (`/legal-clinic:memo`) produces a case analysis memo scaffolded on IRAC, the issue-rule-application-conclusion structure, and flags where research gaps remain.

**While the case is active.** Three agents handle recurring work:
- Clinic Deadline Tracker (`/legal-clinic:deadlines`) adds, reports, updates and closes case deadlines, with malpractice-aware warnings.
- Client Letter Drafter (`/legal-clinic:client-letter`) writes routine correspondence, such as appointment confirmations, document requests and updates.
- Case Status Summarizer (`/legal-clinic:status`) writes the status for a chosen audience: client, professor or court-ready.

**Supervision.** When formal review supervision is configured, the professor works from the Supervisor Review Queue (`/legal-clinic:supervisor-review-queue`).

**End of term.** Semester Handoff (`/legal-clinic:semester-handoff`) produces the end-of-semester case handoff memos. It is the mirror of Student Ramp: one brings students in, and the other passes cases on.